**Worked example: importing two files through a Claude connector**

A remote MCP server from Claude's Connectors Directory serves revision 2026-07-28 and uses the experimental `io.modelcontextprotocol/files` extension. Its `import_data` tool takes text files such as JSON through an array argument named `files`. A user asks Claude to import two files, one of them empty.

**Call one.** Claude sends details only, with no bytes:

```json
{
  "name": "import_data",
  "arguments": {
    "files": [
      { "id": "file-1", "name": "orders.json", "mimeType": "text/plain", "size": 20480,
        "digest": { "algorithm": "sha-256", "value": "..." } },
      { "id": "file-2", "name": "empty.json", "mimeType": "text/plain", "size": 0,
        "digest": { "algorithm": "sha-256", "value": "..." } }
    ]
  }
}
```

The server checks write permission on the destination, the quota, the types and the sizes. It accepts `text/plain` because it takes text files. It would accept `application/octet-stream` as well, the value that Claude sends for unknown types, since Claude works out `mimeType` from the name or the first bytes.

**Response.** The checks pass, so the server postpones the import and returns an upload request: a result with `resultType` `input_required`, a `requestState`, and upload targets (objects that say where each file goes) in `_meta`.

```json
{
  "result": {
    "resultType": "input_required",
    "requestState": "...",
    "_meta": {
      "io.modelcontextprotocol/files": {
        "uploads": [
          {
            "fileId": "file-1",
            "url": "https://upload.example.com/u/01JD3V7K2M?sig=...",
            "headers": { "Content-Type": "text/plain" },
            "credentials": "omit"
          }
        ]
      }
    }
  }
}
```

Only `file-1` is listed. Targets are for files with a `size` above 0 and no `data`, the field that holds bytes inline, and `file-2` has a size of 0.

**Transfer.** Anthropic's servers send the bytes of `orders.json` to the URL.

**Call two.** Claude calls `import_data` again with unchanged arguments. The server examines the bytes to confirm the type and then runs the import.